**Q: I'd like managed-agent sessions to execute on my own machine. How does the Docker demo in claude-quickstarts arrange that?**

The demo in `managed-agents/self-hosted-sandboxes/docker` of Anthropic's claude-quickstarts repository splits the job between the host and short-lived containers, all on hardware you control. It uses a self-hosted environment, which acts as a work queue of sessions instead of a sandbox template. On the host, `ant beta:worker poll` polls that environment and claims sessions. For each claimed session, the poller calls the script passed with its `--on-work` flag, and that script runs a Docker container for the one session. The container's entrypoint is `ant beta:worker run`, so both halves of the demo are built from the `ant` CLI.